**Usage page in the Claude Console is blank thirty seconds after my first request. Setup broken?**

An empty page this early doesn't show that anything is wrong. With Claude Models on Google Cloud (Anthropic managed), the Claude API run by Anthropic and reached through your Google Cloud project, the Usage page can show no data just after your first API call. Usage data can take a few minutes to appear in the Claude Console, and thirty seconds is well inside that delay.

Give it a few minutes and look at the Usage page again before you change anything. To get back there, click **Open Claude Console** on the Claude page in the Google Cloud console.